**Q: Why does every legal reference in my triage output from the ai-governance-legal plugin have a bracketed label next to it?**

Those labels are source tags, and the use-case-triage skill in Anthropic's claude-for-legal repository requires them. Triage typically stays high-level, but when a classification depends on citing a regulation, statute, rule, directive, standard or guidance, Claude is told to tag the citation. No untagged regulatory citation is allowed in the triage reasoning, in the explanation of a red line (something your practice profile treats as an automatic no), or in the conditions list.

The skill gives its reason directly: a triage that says "Art. 22(1)" without a tag "is exactly where a fabricated pinpoint slips past the reader." A pinpoint is a reference to a specific article, annex, subsection or paragraph.